A developer building a contract-summary tool on the Claude API gets a question from the law firm buying it: how long will Anthropic keep the text that passes through?

Claude API customers have two options. One is Anthropic's standard 30-day data retention. The other is Zero Data Retention (ZDR), which is available only on eligible endpoints and models, so the developer has to confirm that the specific endpoint and model in the tool qualify before promising it.

Model choice matters for a second reason. For Anthropic's most capable models, where safety monitoring requires it, Anthropic retains prompts and outputs for 30 days in a governed store that is automatically deleted. The serving path, which handles the requests themselves, is stateless. If the tool uses one of those models, the developer's answer to the firm should describe that 30-day store.